**Q: I've spent ages getting our HubSpot stages tidy, so I'm a bit nervous. When Claude scores my leads and one comes out badly, could it bump the lead to another stage or write it off?**

A low score alone is not grounds for that. The lead-triage skill in Anthropic's Small Business plugin tells Claude never to change a lead's lifecycle stage, and never to mark a lead Unqualified, unless the owner explicitly asks.

Both values matter to the skill's own filter. It pulls contacts whose `lifecyclestage` is `Lead` or `MQL` and whose `hs_lead_status` is not `Unqualified`, so changing either value could remove a contact from later pulls. Claude reads these fields to build the ranking, and edits to them wait for a direct request from the owner.